**Decision Guide: Which Product Counsel Plugin Workflow Fits the Job?**

The Product Counsel Plugin in Anthropic's claude-for-legal repository offers several depths of review. The right choice depends on who is asking and how much analysis the matter needs.

**You are a product manager with a quick question.** Use `/product-legal:is-this-a-problem [question]`. It gives a same-minute triage answer calibrated to your company's risk table, which is the plugin's record of what the company blocks and what it waves through. The command is designed for self-serve use. It answers fast and routes to a real review when it should.

**You are in marketing and have copy about to ship.** Use `/product-legal:marketing-claims-review [copy]`. The review works from a taxonomy of five claim types: puffery, factual, comparative, implied and absolute.

**You are product counsel with a launch to assess.** Use `/product-legal:launch-review [PRD or ticket]`, for example:

```
/product-legal:launch-review PROJ-1234
```

This runs a full review against your company's framework, category by category and calibrated to the company, and it returns action items. Product counsel's other primary workflows are feature risk assessment and maintenance of the calibration.

**One issue needs more than the launch review gives.** Turn to the feature-risk-assessment skill, a deep dive on a single issue. It is also the primary workflow for the GC (general counsel) or legal leadership, who use feature risk assessments for escalated items. The plugin's README reserves it for "the 10% of launches that need depth", says that most launches don't, and tells users not to generate paperwork.